The dice panel that Mateo built for his game-night MCP server stays on "Waiting for a roll…" even though the tool ran. Reading his script again, he finds that he opens the connection on the first line and attaches his listeners afterward.

His panel is an MCP App, interactive UI that an MCP server renders inside a Claude conversation, and the order of calls in the MCP Apps SDK's JavaScript browser client matters. He should create the `App`, set the handlers, and connect last, so the first tool-input and tool-result notifications aren't missed:

```js
import { App } from "https://unpkg.com/@modelcontextprotocol/ext-apps@1.7.5/dist/src/app-with-deps.js";
const app = new App({ name: "Dice View", version: "1.0.0" });
let lastArgs = { sides: 6, count: 1 };
app.ontoolinput = ({ arguments: args }) => { if (args) lastArgs = { ...lastArgs, ...args }; };
app.ontoolresult = ({ structuredContent: sc }) => {
  document.getElementById("summary").textContent = "total " + sc.total;
};
await app.connect();
```

`ontoolinput` receives the tool's `arguments`, `ontoolresult` is where the host pushes the result, and `connect()` performs the handshake with the host.